Deleting a conversation in the Claude browser extension, or removing the scheduled shortcut (a saved, schedule-driven prompt) that launched it, leaves an already captured local session in place in the Compliance API for Claude Enterprise. Two conditions prevent capture in the first place: the organization having HIPAA readiness enabled, or zero data retention (ZDR) applying to those sessions. These rules govern Claude in Chrome local sessions.